Elevator screens in an office tower show a one-line weather note written by Claude Sonnet 5.6, with no room for "Here is today's forecast:". Writing the opening words on Claude's behalf, known as prefill, is no option: Claude 4.6 and later models and Claude Mythos Preview return a 400 error when the last assistant turn is prefilled.

Four techniques remove the preamble instead. The simplest is a direct instruction in the system prompt:

```text
Respond directly without preamble. Do not start with phrases like 'Here is...', 'Based on...', etc.
```

The developer could also direct Claude to put its output inside XML tags, use structured outputs so the response follows a schema, or use tool calling. None of this rules out a small safety net. If an occasional lead-in slips through, post-processing code can strip it before the text reaches the screen.